**Pyvar Arch Compute: a plugin that documents compute workers**

Pyvar Arch Compute is a plugin in the Claude marketplace, where it appears under two categories, Engineering and Code. Its one-line summary reads "Arch: NumPy/Numba JIT, SciPy, Dask, Ray, Celery+Redis task dispatch". That line names the technologies whose architecture the plugin covers, from the numerical libraries at the start of the list to the Celery and Redis pairing that handles task dispatch at the end.

The package holds a single item, a skill called pyvar-arch-compute. The skill is a set of architecture notes, and its intended readers are contributors to the pyvar codebase, which the listing locates at github.com/fibtecltd/pyvar. The plugin's display name and the skill's identifier use the same three words, with the skill written in lower case and joined by hyphens.

According to the skill's description, the notes explain how the pyvar compute workers are built. Three parts of that construction are named: the Monte Carlo kernel written with Numba, the GARCH fitting done with SciPy, and the dispatch of tasks through Celery. Each of these three libraries also appears in the plugin's summary line. NumPy, Dask, Ray and Redis are named in that summary as well, so the summary gives the wider list of technologies while the skill description ties Numba, SciPy and Celery to particular jobs inside the workers.